A member of a Claude Enterprise organization can put questions about organization-wide usage and spend directly to Claude, and can ask about individual sessions when an owner has permitted it. Two things make this possible: a custom role with Analytics at "Can view," and a beta feature called Smart Reports MCP being turned on. If the member wants results split by group, Analytics alone isn't enough, so the role must also be allowed to view the Identity & Access area.